To keep configuration short, the developer of a crossword-hint app hopes to use one secret for two jobs: generating hints with Claude and adding workspaces for new puzzle editors. She picks the Admin API key, assuming that the more powerful-sounding credential covers everything.

It doesn't. Claude Platform has two kinds of API key, and each name describes the key's main job. A Developer API key works with the APIs that call Claude, such as Messages, Files, and Managed Agents. An Admin API key works with the APIs that manage and report on an organization, such as the Admin API and the Compliance API, and it can't call Claude at all.

Her hint generator sends messages, so it needs a Developer API key. The workspace script manages the organization, so the Admin API key belongs there.